Exam week sends bursts of traffic through a university's Go essay-feedback service, and the Claude API occasionally answers 429 Too Many Requests. A teammate proposes code that reads the server's hint about how long to pause and sleeps for that time.

The Anthropic Go SDK already handles the pause between its own retry attempts. If the response carries a `retry-after` header, the SDK waits as long as that header says. If not, it falls back to a short exponential backoff, meaning delays that grow from one attempt to the next. By default there are up to two retries, and `option.WithMaxRetries()` changes that number.

A context timeout doesn't start over when a request is retried, so a deadline on `ctx` covers the call with all of its retries. `option.WithRequestTimeout()` sets a per-retry timeout.